An insurance claims automation runs on Claude Fable 5.1, and its maintainer plans to change the model ID to `claude-fable-5-2` on Friday. He wants a short list of what might fail.

Four differences in Claude Fable 5.2 can break existing code:

1. A failed prefix check (the test that nothing before a thinking block has changed) returns a 400 error.
2. Most models can't read Claude Fable 5.2's thinking blocks. Switching a conversation back to Claude Fable 5.1 drops them, and no error signals it.
3. The older `computer_20251124` computer use tool returns an error on all platforms other than Amazon Bedrock.
4. With the advisor tool (beta), a Claude Fable 5.2 executor requires an advisor that is Claude Fable 5.2 or Claude Mythos 5.2.

He can audit the codebase for each: history edits, model rollbacks, the computer use tool version, and the advisor's model.